A developer at a design agency builds a replay viewer for staff sessions with Claude agents. In one replay, a user says "match this mockup", but no picture follows, and the panel reserved for the assistant's reasoning stays empty.

The viewer reads session transcripts from the Claude Compliance API, which serves them for Claude Enterprise data. A transcript carries three things: user prompts, assistant responses, and tool activity. Thinking blocks are left out, and so are images and any other binary content.

For local sessions, those run on a user's machine, the transcript marks the gap. A placeholder `text` block appears where the binary content was omitted, so the mockup shows up as that placeholder. The viewer should drop its reasoning panel and render the placeholder as text, since there is no image inside the transcript to decode.